**Three environments, three narrow matches**

An ECS task deployed to development, staging and production might tempt a team to broaden a single `subject_prefix` so that all three deployments are accepted by the Claude API. The recommended setup keeps every match as specific as the workload allows and adds configuration per environment instead. With Workload Identity Federation on AWS, that means a separate federation rule for each environment, each carrying its own tightly scoped `match` block.